**Q: I send `thinking: {type: "disabled"}` to Claude Sonnet 5.5 and get a 400. I thought every Claude model accepted that?**

Claude Sonnet 5.5 doesn't. For that model, the Models API reports `thinking.types.disabled.supported` as `false`, which means it rejects `"disabled"`, the setting that turns thinking off, with a 400 error.

Sonnet 5.5 does accept the setting that turns off up-front thinking. Its `thinking.types.between_tools.supported` value is `true`, so you can send this:

```
thinking: {type: "between_tools"}
```

Both flags sit in the model's `capabilities` object and are separate checks. Even with `true`, the Claude API can reject a `"between_tools"` request for another reason, such as an effort level the model doesn't allow with it.